**Pitches versus quizzes: two post-implementation patterns**

"A field guide to Claude Fable 5: Finding your unknowns," by Anthropic's Thariq Shihipar (July 6, 2026), lists two things to ask Claude Code for after implementation. They serve different readers.

| | Pitches and explainers | Quizzes |
|---|---|---|
| Who reads it | Reviewers and experts | The person who ran the session |
| Goal | Buy-in and approvals | Understanding what changed |
| Form in the example | One doc to drop in Slack | An HTML report |
| Placement named | Demo GIF first | Quiz at the bottom |

**Pitches and explainers.** Shihipar counts buy-in and approvals among the most important parts of shipping. He sees two gains from these artifacts. Reviewers who begin with the same unknowns as the author understand faster. Experts approve faster when they can see that the unknowns and common failure points they would have anticipated were accounted for. His example prompt:

```
Package the prototype, the spec, and the implementation notes into a single doc I can drop in Slack to get buy-in. Lead with the demo GIF.
```

**Quizzes.** A long working session may accomplish a lot more than Shihipar realized. Code diffs give him only a light understanding, because much of the behavior depends on existing code paths. He has Claude supply context and then quiz him, and he merges only after passing perfectly. His example prompt:

```
I want to make sure I understand everything that's happened in this change. Give me an HTML report on the changes for me to read and understand with context, intuition, what was done, etc. and a quiz at the bottom on the changes that I must pass.
```